"Wrong again. Fix the dates." That is all a tired paralegal typed in the review box for her document-summary skill. The comment is short and irritated, and it says little about what she needs.

The skill-creator skill from Anthropic's claude-plugins-official repository addresses this with its "explain the why" principle. Even when feedback is terse or frustrated, Claude is to work out the task, what the user actually wrote and why they wrote it, and then transmit that understanding into the skill's instructions.

The same principle asks Claude to try hard to give the reasoning behind everything the skill asks the model to do. Skill-creator's argument is that today's LLMs are smart, have good theory of mind, and can go beyond rote instructions when given a good harness. A revised instruction about dates would therefore say why the dates matter to the work.